One lookup function serves two screens in a payroll-assistant product's admin tool: the customer's standing in Anthropic's program, and whether staff flagged the customer as qualifying. One screen or the other keeps coming up blank.

Both values live on the customer's user profile on Claude Platform, and the betas sent with the request affect what comes back. For Enterprise Frontier Safeguards (EFS), they serve two reads:

- **Status.** The EFS status is `programs.efs`. Retrieve the individual user profile without any beta whose name starts with `user-profiles-`, because some of those betas leave out `programs`.
- **Mark.** The eligibility mark is in `policy_attestations`. Retrieve the profile with the `platform-efs-attestation-2026-11-05` beta. Without that beta the field might be empty, so the response can't confirm a mark.

The developer reads the status first, then retrieves the profile again with the attestation beta to look for the mark.